An up-to-date address with no sign of whether it is verified is what an app gets after refreshing tokens for a person who signed in with Claude. The address is whatever the account holds at that moment, and it appears when the refresh's scopes contain `email`. The claim that would normally signal verification, `email_verified`, is dropped from every ID token that comes from a refresh, so reading its absence as either verified or unverified is a mistake. This applies to the beta of signing in with Claude.